**The assistant `content` array with a tool call**

In the Claude Messages API, the `content` array of an assistant message can hold a `text` block followed by a `tool_use` block. The text is Claude's comment on what it's doing, which it often writes before calling a tool. This applies when the call isn't forced: on Claude Opus 5, for example, a forced response starts with the `tool_use` block. An unforced response might look like this:

```json
{
  "role": "assistant",
  "content": [
    {
      "type": "text",
      "text": "I'll help you check the current weather and time in San Francisco."
    },
    {
      "type": "tool_use",
      "id": "toolu_01A09q90qw90lq917835lq9",
      "name": "get_weather",
      "input": { "location": "San Francisco, CA" }
    }
  ]
}
```